After bringing up a second deployment for the same link to claude.ai, an engineer at a film post-production house starts drafting a request to register the render-queue and shot-list servers all over again.

That request is unnecessary. With a Claude Enterprise MCP tunnel, every MCP server needs exactly one custom connector, which is the entry in claude.ai that points to the server through the tunnel. When you deploy another install of an existing tunnel, you skip each server that already has its connector, so only a server without one needs attention.

For such a server the work is split between two people. The engineer supplies the connector URL, the authentication settings to choose, and the OAuth client ID if there is one. An Owner (the Owner or Primary Owner role) then uses those details to add the connector in claude.ai.